A marina's harbor staff ask Claude which berths are free, and the developer wants to ship a config edit without a pause. Reviewing the install, she finds `container_name` entries in `docker-compose.yaml`.

That rules out the no-gap change for a Claude Enterprise MCP tunnel on Docker Compose, which needs all four of its conditions: room under the tunnel client limit, no extra services, none of the barred file settings, and MCP servers off the project's Docker network. With any one unmet, she uses the ordinary deploy from the deployment directory:

```bash
docker compose stop tunnel-client &&
  docker compose up -d --force-recreate mcp-proxy tunnel-client &&
  sleep 5 && docker compose logs mcp-proxy
```

This path has a gap. The host takes no new requests until open calls end and the new tunnel client connects, and the stopping client gives open calls up to 60 seconds. She then looks for `mcp-proxy listening` in the proxy's log, and for `relay authenticated` with no `at capacity` line in `docker compose logs tunnel-client`.